For an internal status page, a developer at a solar-installation firm lists every limit on the quoting workspace, inherited ones included. A group they expected still doesn't appear, and they wonder what the page should tell readers.

When the workspace list endpoint of Claude Platform's Rate Limits API is called with `include_inherited=true`, the lack of a workspace override no longer hides a rate limit group. Only two reasons for absence remain:

* The group doesn't apply to that workspace. A model group applies when the workspace can access at least one of its models.
* The organization has no limit set for the group.

Querying the organization list endpoint helps tell them apart, since it shows the limits configured at the organization level. The parameter defaults to `false`, in which case only overrides are listed, and a value that isn't a boolean returns a 400 error. Both endpoints require Admin API credentials.